Customers of an SEO-audit service pay a flat fee per site crawl, so each job needs a hard ceiling on spend, including the many helpers a large site sets in motion. The developer had planned to tally costs client-side and attach a limit if things got expensive.

A session budget in Claude Managed Agents (beta) does this on the platform. It caps the session's spend, and dynamic workflow runs, where an agent processes many items across threads, count toward it. Timing matters: the budget must be set when the session is created, because one can't be added to an existing session.

The amount is in cents. A `max_list_cost.amount` of `"25000"` is $250.00, not $25,000, and `"500"` is $5. When the session reaches the budget its runs pause, and they resume if the budget is raised or removed.